**CRM tag, Zoom Revenue Accelerator API**

The CRM tag is one of six tags, or groups of operations, in the Revenue Accelerator endpoint inventory that ships with the partner-built Zoom plugin in the GitHub repository anthropics/knowledge-work-plugins. It holds 12 operations. Every one of them sits under the `/zra/crm/` path prefix on the base URL `https://api.zoom.us/v2`. No CRM operation carries a Deprecated label, unlike the Accounts, Conversations, Deals and Teams tags, which each include deprecated `/iq/` operations.